Before a customer demo, a solutions engineer named Rafael wants to check an authorization that he stored through the Claude API for an outside tool connection. He would rather test the stored item directly than wait to see what happens on stage.

The Claude API beta has an endpoint named Validate an MCP OAuth Credential. It applies to a credential of the MCP OAuth kind held in a vault, the resource that credentials are nested under:

```
POST /v1/vaults/{vault_id}/credentials/{credential_id}/mcp_oauth_validate
```

Rafael fills in two placeholders. `{vault_id}` is the ID of the vault, and `{credential_id}` is the ID of the credential inside it. The method is `POST`, and the final segment is `mcp_oauth_validate`, written in lowercase with underscores. If he does not have the credential's ID at hand, List Credentials at `GET /v1/vaults/{vault_id}/credentials` lists the credentials in that vault.